**The `[` key in Claude Code transcript mode**

In Claude Code's fullscreen rendering (a research preview), pressing `Ctrl+o` to enter transcript mode and then `[` writes the full conversation into your terminal's native scrollback buffer, with all tool output expanded. The conversation becomes ordinary terminal text, so `Cmd+f`, tmux copy mode, and any other native tool can search or select it. A long session may pause for a moment during the write. The effect lasts until you exit transcript mode with `Esc` or `q`, which returns you to fullscreen rendering, and the next `Ctrl+o` starts fresh.